**A colleague told me Claude Managed Agents isn't reachable through Google Cloud. True?**

That's wrong for Claude Models on Google Cloud (Anthropic managed), the Claude API that Anthropic runs and you access through a Google Cloud project. Claude Managed Agents is available there, including sessions.

These features come with it, all in beta: agent configurations, async tools, cloud sandboxes, self-hosted sandboxes, event deltas, GitHub access, memory stores, multiagent orchestration (dynamic workflows and session threads), outcomes, permission policies, scheduled deployments, session budgets and vaults.

Certain Messages API features work with Claude Managed Agents too, for example the Files API and the MCP connector. Each feature's page gives details under **Availability**. Before adopting self-hosted sandboxes, read the entries on memory stores and workers in this offering's list of unsupported features.